A bootcamp student called Dele has just been sent a link to a landing page design in Figma. He has a coding assistant connected to Figma but has no idea what to type first, and he suspects that there is some special syntax to learn.

With the Figma plugin for Claude Code, the basic usage is an ordinary request. The user shares a Figma URL and asks Claude to implement the design. This works because the plugin connects Claude Code directly to Figma design files, so the link points Claude to the design to be built. The plugin's marketplace listing offers this example prompt:

```
Implement this Figma design: [paste Figma URL]
```

Dele replaces the bracketed text with the link that he received and sends the message.